# Questions and answers: routing and replaying conversations on Claude Fable 5.2 and Claude Mythos 5.2

These answers concern Messages API conversations that contain `thinking` blocks, which hold a model's reasoning from earlier turns.

**Should I strip thinking blocks, at least the empty ones?**
No. With Claude Fable 5.2, send all of them back unmodified on every turn, and that includes blocks with nothing in them.

**My router sometimes drops from Claude Fable 5.2 to Claude Fable 5. What happens?**
Claude Fable 5 can't read Claude Fable 5.2's blocks and proceeds without them. The API discards those blocks and the request succeeds. The same holds when a fallback causes the switch.

**How do the Mythos models behave?**
Upgrading from `claude-mythos-5` to `claude-mythos-5-2` preserves earlier reasoning, because Claude Mythos 5.2 reads Claude Mythos 5's blocks. In reverse, Claude Mythos 5.2's blocks are unreadable to Claude Mythos 5, so the API drops them while still completing the request.

**Can I replay saved conversations from a different account?**
Only the producing account, or an account linked to it, keeps Claude Fable 5.2 thinking blocks. Any other account has them dropped by the API. The rule is the same for Claude Mythos 5.2.

**How does my code notice a refusal from Claude Fable 5.2?**
Test for `stop_reason: "refusal"`, then read `stop_details.category` for the refusal category.

**Is there a built-in fallback setting?**
Consider `fallbacks: "default"`. It is in beta, on the Claude API and on Claude Models on Google Cloud (Anthropic managed). A fallback changes models, so the API drops any Claude Fable 5.2 blocks that the receiving model can't read.